A support engineer at a help desk software firm gets a bug report: in the Windows client, the panel that should show a remote customer's desktop stays empty. She opens the C++ code and finds these lines:

```cpp
IZoomVideoSDKUser* sharingUser = ...;
IZoomVideoSDKCanvas* shareCanvas = sharingUser->GetShareCanvas();
shareCanvas->subscribeWithView(hwnd, aspect);
```

The Windows Video SDK guide in the Zoom plugin for Claude names this pattern as a common mistake. Calling `GetShareCanvas()` on the `IZoomVideoSDKUser` object and then `subscribeWithView(hwnd, aspect)` doesn't work for remote screen shares, and it may fail or show nothing. According to the guide, the user object's method doesn't give access to the active share stream.

The fix is to use the `IZoomVideoSDKShareAction*`, the object representing one specific share stream, which the Zoom Video SDK provides in the `onUserShareStatusChanged` callback. The canvas then comes from that object:

```cpp
IZoomVideoSDKCanvas* shareCanvas = pShareAction->getShareCanvas();
```